`retrieve` on `client.beta().environments()` fetches one Claude Managed Agents (beta) environment, given its ID, in the Anthropic Java SDK. Its companion `list`, called with no arguments, lists environments. Between them they cover lookup: one call for a known ID of the form `env_...`, the other for seeing which environments exist.

```java
var env = client.beta().environments().retrieve(environment.id());
var environments = client.beta().environments().list();
```